`admin_api_key_deleted` is the Claude Compliance API activity type that records the deletion of an admin API key. It appears in the paginated feed returned by `GET /v1/compliance/activities`. The activity's `admin_api_key_id` string contains the tagged ID of the key that was deleted, and its `actor` field is present alongside it. The `activity_types[]` query parameter narrows the feed to these deletions:

```
GET /v1/compliance/activities?activity_types[]=admin_api_key_deleted
```